`usage.list_cost` on a Claude Managed Agents (beta) session is the session's cumulative consumption priced at public list rates. It has two parts: `amount`, a whole number of cents written as a string, and `currency`, a currency code.

```json
{
  "list_cost": {
    "amount": "187",
    "currency": "USD"
  }
}
```

This example means $1.87, since the amount is 187 cents.